**I've shepherded proposals elsewhere but never an MCP SEP. What's the timeline around the formal review meeting?**

SEP-3398 (accepted 2026-10-14) places formal reviews of Model Context Protocol proposals at regular Core Maintainer (CM) meetings during the review window, in four steps.

Two weeks ahead, release managers pick ready proposals together with the Core Maintainers and publish the agenda with proposal links. In the week before the meeting, reviewers comment asynchronously, while authors and sponsors reply and flag questions that need discussion. At the meeting, the author, Working Group lead, or designated CM presents the proposal, the remaining questions, and any available implementation feedback. Afterward a recorded vote opens, and the outcome and required follow-up are published both on the SEP PR and in the review queue.